**Weather API, currency API, ticket system. What Claude feature connects these to a chat?**

The feature is tool use. With it, you give Claude tools to call external services and APIs from within the Messages API, so each of your three services can be offered to Claude as a tool.

You don't have to move to another product for this. The Messages API gives direct model prompting access and is best for custom agent loops and fine-grained control, and tool use works inside it. Anthropic's other way to build is Claude Managed Agents, a pre-built, configurable agent harness that runs in managed infrastructure and suits long-running tasks and asynchronous work. For a loop that you write yourself, use the Messages API with tools.